When every model fails an agent task because of an absent package or an uncommitted fixture file, the score describes the environment rather than any model. Obstacles placed on purpose as part of the task are a different matter and should be told apart from such gaps. Catching the problem means verifying four things about the agent's surroundings: that services can be reached, fixtures are populated, documentation is there and dependencies are installed. This is the "Environment is complete and functional" item in the Phase 1 audit checklist of Anthropic's eval-audit-and-sweep skill.